# What a client developer notices, and the self-hosted Claude Managed Agents setting behind it

You may call a self-hosted Claude Managed Agents server without ever seeing its settings file. These observations from the client side each trace back to one setting that the operator controls.

**"My session IDs contain `local`."** An ID such as `sesn_local_01…` reflects the default of `server.id_marker` (`CMA_SERVER__ID_MARKER`). An operator who sets it to `none` gets IDs such as `sesn_01…`, matching the hosted service, so the ID's form alone doesn't prove that a session is hosted.

**"My connection hangs before anything comes back."** One possible cause is `server.max_connections`. At its limit, a new connection waits until another closes or the client gives up. Your open event streams count toward the total, as do worker polls and health probes. On Kubernetes the crowding can reach the probes, and the kubelet restarts a pod whose probes wait too long. With the default of `0`, no limit exists and the cause lies elsewhere.

**"Some events reach my stream slightly late."** With several servers on PostgreSQL, the server that holds your stream may not be the one that recorded the event. Each server asks the database for the latest events in its streamed sessions every `store.event_poll_interval`, `25ms` by default, and such an event waits at most about that long.

**"The operator can't find my error message in the log."** Messages from `4xx` and `5xx` responses are logged only when `logging.errors` is `true`, and it defaults to `false`. Once it is on, a logged message can quote a value from your request.